Either of two conditions earns a P&L or balance-sheet line a place in the month-end commentary table. One is an absolute variance equal to or greater than the firm's materiality threshold, and the other is membership of the "always comment" list. Claude is told to flag lines by this either-or rule in variance-commentary, a skill of the month-end-closer plugin in Anthropic's GitHub repository anthropics/financial-services.